Reading a preview of a company that lost money a year ago, a portfolio manager finds two cells with text where she expected percentages: one in the profit-growth row and one beside a business division. She wonders whether something broke. Both are deliberate rules of the earnings-preview-single skill in the S&P Global plugin, in Anthropic's financial-services repository. Year-over-year (y/y) growth in earnings per share (EPS) follows the same logic as revenue growth: current quarter minus year-ago quarter, divided by the year-ago quarter. When that base EPS is negative, the skill shows "n.m." instead. For segment growth, it matches each segment by name to the year-ago quarter. If the prior-year row is missing, the figure is marked "y/y not available", because the skill forbids estimating or fabricating prior-year segment data.